A developer who wants to see the Claude Agent SDK used in a web chat, with React in the browser and Express on the server, can find that combination in `simple-chatapp`, the Simple Chat App in the anthropics/claude-agent-sdk-demos repository. It should be treated as an example to run and read. It was written to demonstrate the SDK, not to be deployed as a production service as it stands.